A junior developer is asked to add an access group to the team's Anthropic organization through Terraform and wonders how little he can write. The answer is one argument. The Anthropic Terraform provider's `anthropic_beta_rbac_group` resource, which manages an RBAC (role-based access control) Group, needs only a name. The provider's documentation gives this example, where "Engineering" is a sample group name:

```terraform
resource "anthropic_beta_rbac_group" "example_beta_rbac_group" {
  name = "Engineering"
}
```

This block is enough because `name` is the sole required argument. The optional `deletion_protection` argument is left out, so it takes its default of `true`. Everything else on the resource, such as `id` and `created_at`, is read-only and isn't written in the configuration. He swaps in his own group name. The provider is in public beta, so later versions may require configuration updates.